# Looking up versus changing: two kinds of work in [Retiring] Intuit QuickBooks

The [Retiring] Intuit QuickBooks connector for Claude, which will stop working in January 2027, handles both questions and actions. Its marketplace listing describes the two side by side.

| Area | Looking up | Changing or sending |
|---|---|---|
| Money owed | A/R (accounts receivable) and A/P (accounts payable) aging show who owes the business and which bills are coming due | Generate and send payment links and reminders |
| Sales | Sales broken down by customer or product reveal what drives revenue | Create, update, send, duplicate and schedule invoices and estimates; add customers and products |
| Payroll | Look up payroll details | Add an employee or set base pay when needed |
| QuickBooks Capital | Check loans and peer lending benchmarks | None described |

Payroll sits on both sides of the table. The listing offers "fast read-only answers on payroll and QuickBooks Capital," and it then adds two payroll changes, a new employee and base pay, for the times a user needs them.

Sending carries a stated safeguard. For invoices, estimates, payment links and reminders, the listing promises "a clear preview and your confirmation before anything is sent."

The names of the customer and invoice tools show the same split. `qbo_contact_search_customer` and `qbo_sales_get_invoices` use the verbs search and get. The others use verbs of change: `qbo_contact_create_customer`, `qbo_sales_create_invoice`, `qbo_sales_update_invoice`, `qbo_sales_duplicate_invoice` and `qbo_sales_delete_invoice`.